Storing Claude's thinking output between a tool request and the tool's result means storing more than the reasoning text. The Claude API checks the authenticity of the thinking blocks it gets back, and it relies on cryptographic data in each block to do so. That data is the thinking block's signature. An application that persists a turn while a tool runs should therefore save the block complete and unaltered, so that the signature is present when the tool results are posted.